**A pub-quiz generator sorts its web settings**

To write sports trivia, a pub-quiz app lets Claude look things up online through the Messages API web search and web fetch tools. Its requests cap the number of lookups, restrict the sites, set a location and configure source references. The developer is moving to Claude Managed Agents (beta) and needs to know which settings survive.

Four fields carry over unchanged: `allowed_domains`, `blocked_domains`, `max_content_tokens` and `user_location`. They are now set once, on the `web_search` and `web_fetch` entries of the agent toolset's `configs` array, not on every request.

Three fields are not available in Managed Agents: `max_uses`, `citations` and `cache_control`. The quiz app keeps its site list and location, but its lookup cap (`max_uses`) and its `citations` setting have no field to move into, so the developer should review whatever depends on them before switching.